Some self-hosted Claude Managed Agents servers can usually pick up a model that came out after their release with no settings change at all. They do this by looking the model up in the list of models that the provider publishes. Two providers work this way: the Claude API, selected with `inference.provider` set to `anthropic` (the default), and Amazon Bedrock, selected with `bedrock`.